# Working with `uv` or without it in the Anthropic SDK for Python

The anthropics/anthropic-sdk-python repository uses `uv` for dependency management and also describes a standard `pip` route for contributors who don't want to install it.

| Task | With `uv` | Without `uv` |
|---|---|---|
| Python version | Provisioned automatically | You make sure you have the version in `.python-version` |
| Install dependencies | `./scripts/bootstrap`, or install `uv` manually and run `uv sync --all-extras` | Create a virtual environment, then run `pip install -r requirements-dev.lock` |
| Build the package | `uv build` | `python -m build` |

The first row explains the project's choice. CONTRIBUTING.md says that `uv` is used because it automatically provisions a Python environment with the expected Python version. On the `pip` route that check falls to the contributor, who can create the virtual environment in whatever way they like.

Either build command creates a distributable version of the library as two files in the `dist/` directory. One is a `.tar.gz` that holds the source files. The other is a `.whl`, a wheel file, which can be used to install the package efficiently:

```sh
$ pip install ./path-to-wheel-file.whl
```

Building a wheel is one way to use the repository's code directly. Installing via git is another, and it takes a single `pip` command:

```sh
$ pip install git+ssh://git@github.com/anthropics/anthropic-sdk-python.git
```